# Questions and answers: installing Anthropic SDKs for Python, TypeScript and Java

**What installs the Python SDK, and how little code does a Claude API call need?**
Run `pip install anthropic`, save the following as `quickstart.py`, and start it with `python quickstart.py`:

```python
import anthropic

client = anthropic.Anthropic()
message = client.messages.create(
    model="claude-opus-5-6",
    max_tokens=1000,
    messages=[{"role": "user", "content": "Describe a comet."}],
)

for block in message.content:
    if block.type == "text":
        print(block.text)
```

**Which npm package is the TypeScript SDK?**
It is `@anthropic-ai/sdk`. The Claude API quickstart prepares the folder with `npm init -y`, then `npm pkg set type=module`, then `npm install @anthropic-ai/sdk`. The command `npx tsx quickstart.ts` executes the program.

**Does the Java quickstart need a particular JDK?**
Yes, JDK 25 or newer. Either Gradle or Maven must also be reachable on your `PATH`.

**Where does the Java code go?**
Name the file `QuickStart.java` and save it in the Java source directory of the project. In most projects that is `src/main/java/`.

**What are the Java SDK's coordinates?**
The group is `com.anthropic` and the artifact is `anthropic-java`, hosted on Maven Central. Gradle users add `implementation("com.anthropic:anthropic-java:3.27.0")` to the dependencies in `build.gradle.kts`. Maven users add a dependency with that groupId and artifactId to `pom.xml`.

**Is 3.27.0 the Java SDK version to use?**
That number is the one in the quickstart's build files. Look up the artifact on Maven Central to find the current version.